Six settings cover access and delivery in the iMessage plugin for Claude Code. Handling of unlisted senders is set by `dmPolicy`, and the permitted senders are listed in `allowFrom`. Group chat participation goes in `groups`, while the regexes that count as a mention go in `mentionPatterns`. The split threshold for outgoing text is `textChunkLimit`, and the split strategy is `chunkMode`. All six are top-level keys of one file, `~/.claude/channels/imessage/access.json`.